The 25-child-thread cap in Claude Managed Agents (beta) applies per session and counts idle threads until they are archived. Two kinds of thread are exempt: advisor threads, and threads belonging to a dynamic workflow run, which is a job the agent starts for work with many pieces. A run has separate limits. Today 64 of its threads can work at once, a number the API doesn't promise, and 1,000 threads is the limit over its life, though not a hard ceiling.